File type support in the Claude Files API follows the model's own support for each type. A `file_id` can appear in a Messages request on every model that handles that kind of file. Images are the simple case, as all current Claude models support them. For PDFs, and for other file types used with the code execution tool, the list of supporting models is given with those features and should be checked there.